A per-request token was part of Claude Code's system prompt attribution block before v2.1.181, whenever the connection used a custom base URL or Microsoft Foundry. Anyone running one of those earlier versions should omit the block when connecting to Microsoft Foundry directly, or when their LLM gateway caches on the request body or forwards requests to a third-party provider. The environment variable that omits it is `CLAUDE_CODE_ATTRIBUTION_HEADER`, set to `0`, for example in a `settings.json` file:

```json
{
  "env": {
    "CLAUDE_CODE_ATTRIBUTION_HEADER": "0"
  }
}
```